A brewery's engineer keeps the definitions for a batch-notes agent as files in a repository. After moving the project to Amazon's cloud, he starts listing which terminal commands need special routing and which follow along on their own.

The list is short. Once Anthropic's `ant` CLI is configured for Claude Platform on AWS, every command goes to the AWS gateway, including `ant apply`, the command that syncs agent and environment files from a repository. The configuration needs `ant` 1.42.0 or later, and `ant apply` needs a newer version than that.

```sh
export AWS_REGION="<region>"
export ANTHROPIC_AWS_WORKSPACE_ID="<workspace-id>"
ant auth status
ant models list
```

The status check confirms that AWS is the active credential. One command is an exception: `ant beta:worker` doesn't read the AWS settings, so these variables have no effect on it.